An uploaded style guide seems to have vanished. The developer of a comic-script editing tool sent it through the Files API successfully, yet the Claude Console shows no such file, and she also can't tell whose budget the calls hit.

Files, message batches, and skills are scoped to a workspace, a section of the organization's API usage. The `anthropic-workspace-id` response header gives the ID of the workspace a request ran in, confirming whose usage, cost, and rate limits it counted toward. To find the request's resources:

1. Read the `wrkspc_` ID from the header.
2. Look up that ID's name on the Workspaces page in the Claude Console (`platform.claude.com/settings/workspaces`).
3. Select that name in the workspace picker on a page such as Files (`platform.claude.com/files`).

Sessions, message batches, and skills are found the same way. Responses to Admin API requests and 401 errors lack the header.